**Signing a Zoom RTMS handshake**

To produce a signature for a Zoom RTMS handshake, join the client ID, the meeting UUID and the stream ID with commas in that order, hash the result with HMAC-SHA256 using the client secret as the key, and encode the output in hex:

```javascript
const message = `${clientId},${meetingUuid},${streamId}`;
crypto.createHmac('sha256', clientSecret).update(message).digest('hex');
```

When this step is done incorrectly, the handshake fails with `status_code` 3. The RTMS skill in the partner-built Zoom Plugin for Claude files that failure under Invalid Signature.